**Where Claude Code output styles apply**

An output style in Claude Code, the instructions that set Claude's role, tone, and response format, applies to the main conversation and to a fork. A fork inherits the parent's whole conversation and system prompt, so the style carries into it. Other subagents are outside its reach: each runs its own system prompt, and the selected style doesn't change how those helpers respond.